To get a firmer reading on one version of her Claude-powered flight-rebooking assistant, a developer starts copying its folder into a new round, planning to rerun it and average the two scores by hand.

The `/claude-api hillclimb` layout makes that unnecessary. A wide confidence interval is narrowed with more reps, meaning repeated runs of the same cases. She appends the extra rows to that variant's existing `results.jsonl`, does the same for the baseline's file so the comparison stays fair, and rebuilds the report once the runner has exited. The builder is `shared/evals/report/build-report.mjs`, or `build-report-lite.mjs` if the full one is not on disk, run with `node` or `bun` on `.claude/hillclimb/<flow>/`. It recomputes from whichever rows it finds, so no new round directory is created.